**Getting fresh pods after an MCP tunnel upgrade on Helm**

Pods can stay in place after the upgrade that corrects a Claude Enterprise MCP tunnel's domain or ID, so Helm installs with a setup-issued server certificate end with an explicit restart. Timing matters. Setup must have passed, no rollout may still be in progress, and none of the pods labeled `app.kubernetes.io/component=gateway` may be `Terminating`. With all three confirmed, run the following, swapping in your install name if it isn't `mcp-tunnel`:

```bash
kubectl -n mcp-tunnel rollout restart deployment/mcp-tunnel
```